**A deadline set by your connect token's expiry**

The expiry of a connect token is the date to plan around when a Claude Enterprise organization disallows new API keys. Until then, the tokens already issued for your MCP tunnels continue to work. No replacement can be made, though, because both connect tokens and setup tokens follow the API key setting. Contact the Anthropic account team ahead of that date about allowing new API keys. In claude.ai, Owners see this state as **Creating tunnel tokens is turned off for this organization**.